# Design note: a PDF question-answering feature on the Claude API

**Goal.** Users ask Claude about PDFs, such as the refund deadline in a contract or the best quarter in an annual report. The Claude API supports this as long as the PDF is sent in the same request as the question.

**Block format.** Each PDF goes in a document block, a content block whose `type` is `"document"`. Its `source` field can hold a public URL, a file ID from the Files API, or the PDF as base64 text. The base64 form also requires a `media_type`, shown here in Python with `pdf_data` as the encoded file:

```python
{
    "type": "document",
    "source": {
        "type": "base64",
        "media_type": "application/pdf",
        "data": pdf_data,
    },
}
```

**Charts.** Some annual reports show quarterly revenue only in a bar chart, with no matching figures in the text. The design includes no preprocessing for this case. Claude receives two things for each PDF page, a picture of the page and its text as a string, so it can answer from the chart which quarter had the highest revenue.

**Delivery rule.** The app picks a method per file, checking in this order:

1. A PDF with a public URL is sent by URL.
2. A PDF without one that is large, or that appears in many requests, is uploaded once with the Files API and then sent by its file ID.
3. Any remaining PDF is sent as base64.

**Applied to contracts.** Each contract is a private 80-page PDF on the app's server, and a lawyer asks many questions about it. Rule 2 applies, since base64 would put all 80 pages into every request.